# Design note: compacting a long conversation on a Claude message thread

A long agent loop on the Claude Messages API can use a message thread (beta) to avoid re-uploading its history. Eventually the agent may want compaction, meaning that older turns give way to a summary. A thread only grows at the end, so its earlier turns cannot be swapped for a summary in place. Compacting means starting another thread from the summary.

**Summary written by the application.** Your code produces the summary and sends it as an ordinary message in a new create request, along with `system` and `tools`. No beta header is needed beyond the one for threads, `message-threads-2026-08-12`. This design is the portable one, since it works on every model and platform where threads are supported.

**Summary written by the API.** With compaction at a token threshold, the API writes the summary once the conversation reaches that size. A thread accepts one form of the `compact_20260112` edit for this purpose, on the Claude API, Claude Platform on AWS, and Claude in Microsoft Foundry. Compaction on demand cannot be used with threads.

**Effect on refusal handling.** Ordinarily, `stop_reason: "refusal"` means the thread should not be continued. The server may be holding the refused turn, which a continue request has no way to delete, so the application creates a new thread that drops or rewords the offending turn. The SDK thread helper does so by itself. When the API writes summaries, the handler needs an earlier branch. A refused response with a `compaction` block means the summary was refused and nothing was stored, so the drop-or-reword procedure does not apply to it.